**Q: I'd like MCP tools to send images back to Claude, not just text. What do I change in my Java code?**

Upgrade to Anthropic Java SDK 3.25.0 or later and switch the beta header. Version 3.25.0 (2026-12-18) added images in MCP (Model Context Protocol) tool results. Send `mcp-client-2026-11-21` in place of earlier MCP beta headers.

Then review any code that reads tool output. In the beta types, the items of `mcp_tool_result` content became either text blocks or image blocks. Code that assumes every item is text needs to check each item's type before using it, since an item may now be an image.